# Self-check quiz: changing a Claude conversation after it has started

These questions cover mid-conversation system messages, which add instructions partway through a conversation, and the Messages API beta for mid-conversation tool changes, which needs a beta header.

**Questions**

1. A tool is declared in `tools` with `defer_loading: true` and no block has mentioned it. Is it offered to the model?
2. A `tool_removal` block withdrew a tool three turns ago. What brings it back?
3. Which reference type takes `server_name` but no `name`?
4. Name the supported Sonnet and Haiku models.
5. How does a Managed Agents session receive a new system instruction?
6. Are mid-conversation system messages eligible for zero data retention (ZDR)?

**Answers**

1. No. Declared tools are offered from the start by default, but a deferred one stays withheld until a `tool_addition` block surfaces it.
2. A later `tool_addition` block, effective from its position onward.
3. `mcp_toolset_reference`, which stands for a whole MCP toolset. A single MCP connector tool uses `mcp_tool_reference` with both `server_name` and `name`, and a tool declared in `tools` uses `tool_reference` with `name`.
4. `claude-sonnet-5-5`, `claude-sonnet-5-6` and `claude-haiku-5-5`. The rest of the list is `claude-opus-4-8`, `claude-opus-5`, `claude-opus-5-5`, `claude-opus-5-6`, `claude-fable-5`, `claude-fable-5-1`, `claude-fable-5-2`, `claude-mythos-5`, `claude-mythos-5-1` and `claude-mythos-5-2`. Tool changes cover identical models. Other models call for migrating or using the top-level `system` field.
5. Through a `system.message` event, which governs that turn and every later one. The agent's own `system` field cannot change during the session.
6. Yes, though Covered Models carry restrictions. The messages use the standard inference path of the Messages API, and nothing remains stored server-side after the response.